Although `eager_input_streaming: true` turns off buffering of a Claude API tool's input so that fragments stream as they are generated, it does not promise incremental delivery in every case. The exception concerns Claude Opus 5.6 and Claude Sonnet 5.6 with a tool that sets both fields:

```json
"eager_input_streaming": true,
"strict": true
```

On those two models the tool's input is still checked, and it can arrive all at once at the end.